**The MCP "Build an MCP server" tutorial**

"Build an MCP server" is the Model Context Protocol tutorial (docs version 2026-07-28) that walks through creating a simple weather server. The finished server exposes two tools, `get_alerts` and `get_forecast`, and is then connected to an MCP host, Claude for Desktop. That choice of host was made for simplicity and is not a restriction, because MCP servers can connect to any client. A separate guide covers building your own client.